**Polishing a first-draft document or spreadsheet**

A first version of a feedback report or workbook from the Claude app can be improved in a follow-up message. After looking over the file, the user names the changes wanted: charts, comparison tables and callout boxes in the spreadsheet, or better typography and a refined color scheme in the document. A request might open with "Add visual polish to these files." This works because Claude picks up on design language and quality cues when it creates files.